The Anthropic branding requirement in the algorithmic-art skill, from the anthropics/skills GitHub repository, has a defined scope. The skill words it as "Keep Anthropic branding (UI styling, not art colors)." Claude is told to preserve the branded look of the HTML artifact's interface, meaning its UI colors, fonts and gradients, while the rule does not govern the colors used in the generative artwork itself.